Spend limits and rate limits are the two kinds of limit that can be set for a Claude Platform workspace, the unit that an organization uses to separate projects, environments, or teams. They aren't configured in the same place: the Claude Console has one page for setting a workspace's spend limits and a different page for setting its rate limits.